**Q: Our nightly job collects Claude usage and cost data. I was going to reuse the Admin API key we already have. Good enough, or is there a safer setup?**

Give the job a key of its own. A service calling the Usage and Cost Analytics API (beta) with an Admin API key should have a dedicated one, kept in a secrets manager and rotated on a regular basis. With a Console Admin API key, set a key expiration at creation time, which enforces the rotation.

Claude Console organizations have a keyless alternative: a Workload Identity Federation rule with the `org:admin` scope. Your job then receives short-lived tokens, and no long-lived key exists that could leak.